On the Claude Console's Sessions page, at `platform.claude.com/sessions`, **Created by** tells you who started a given Claude Managed Agents (beta) session. The page lists every session in the workspace, and alongside the creator it gives each session's status, agent, token usage, cost and creation time. Selecting a row opens the session viewer, which is limited to Developers and Admins.